**Parsing the raw JSON: does the Academy enrollments endpoint return a bare array?**

*My parser expects a list at the top level. I also need to know how to read a result with nothing in it.*

The top level is an object. The Admin API puts Claude Academy enrollments (each one a member's record in a course) in a `data` array, and a `next_page` field sits beside it. In a response that fits on a single page, `next_page` is `null`. Point your parser at `data` rather than at the root.

When `data` is empty, no enrollments count toward your organization. If you use the Python SDK and loop over `client.organization.academy.enrollments.list(...)`, further pages are fetched for you. The endpoint is limited to Claude Enterprise organizations without HIPAA readiness enabled.